**Q: My script attaches files to Jira issues, and other people choose the filenames. Why shouldn't I just pass the name to curl's `-F` option?**

Because curl reads `,`, `;` and `"` in a name as more files and options. The reference in the jira-api skill of Anthropic's claude-tag-plugins repository therefore says never to use `file=@NAME` and never to put the original name in `filename=`. Send the file on stdin with a plain name that you typed yourself, plus its `type`, using `application/octet-stream` if you are unsure.

For a file that someone else named, get the path into `$f` with `find DIR -type f`, which skips symlinks, and redirect with `< "$f"`. `URL` is `/rest/api/3/issue/{keyOrId}/attachments` on your Jira Cloud site.

```
curl -F "file=@-;filename=screenshot.png;type=image/png" -H "X-Atlassian-Token: no-check" URL < "$f"
```